Four questions settle whether a Claude Enterprise MCP tunnel calls for your own certificates. Is the deployment barred from holding a setup token or reaching `api.anthropic.com`? Must the certificate authority (CA) key stay out of it? Will you deploy through Kustomize or `kubectl apply`? Do you want multiple clusters on one shared CA? When every answer is no, go with a setup token.